**Can one S3 bucket have two registrations, one named "staging" and one named "prod"?**

*We'd like separate display names for the same bucket in Enterprise Frontier Safeguards.*

No. In Enterprise Frontier Safeguards (EFS, in beta) customer-owned storage, registering a bucket through the Claude Admin API creates an External Storage, which is Anthropic's record of that bucket. Anthropic refuses a second registration of a bucket that already has one. If your request is turned down for that reason, look up the earlier record by listing your organization's External Storage:

```
GET /v1/organizations/external_storage
```

Authenticate with an access token that has the `org:admin` scope and belongs to an account with the admin role. Find your bucket in the list and continue the setup with that record's `id`, which starts with `estrg_`.